**I tried to deny and block a connector in one Claude API call and got a 503 saying `block_not_recorded`. What state is it in now?**

Half of the job is done. From Deny Connector Request (`POST /v1/organizations/connector_requests/{directory_connector_id}/deny`), a `503` with error code `block_not_recorded` means the waiting members were denied but the block was not recorded. The missing piece is the Connector Request Block, which stops members from asking for the connector.

Repeat the call to finish, keeping the same body:

```json
{ "block": true }
```

A retry on a `denied` request sets the block when `block` is true and none is set yet. This is the beta Connectors API (header `anthropic-beta: ce-connectors-2026-09-16`), for Claude Enterprise organizations without HIPAA readiness enabled.